**Canopy's motion, ordered by duration**

The build plan for Canopy, the JIRA-like app specified in Anthropic's archived riv2025-long-horizon-coding-agent-demo repository (`prompts/canopy/BUILD_PLAN.md`), assigns a time to most animations. Arranged from shortest to longest, they run as follows.

- **50ms:** On page load, cards enter in a stagger, each delayed 50ms after the one before.
- **100ms:** A clicked button scales to 0.98. A card picked up for dragging scales to 1.02, gains shadow and rotates slightly. Board columns slide up with a 100ms stagger each.
- **150ms:** A hovered button scales to 1.02, and a dropdown opens by fading and sliding down.
- **200ms:** A hovered card lifts, and a checkbox's checkmark draws in. A modal fades in while scaling from 0.95. A slide panel closes with ease-in timing. A dropped item snaps into position with a spring.
- **250ms:** The 680px slide panel slides in from the right with ease-out timing, so opening takes longer than closing.
- **300ms:** A toast, the brief message that reports an action, slides in from the top. An invalid drop makes the item shake.
- **1s, repeating:** The loading spinner rotates indefinitely.
- **5 seconds:** An undo toast gives the user this window to reverse an action. Toasts, including error toasts for failures, are Canopy's notifications; they are local only, with no external push notifications.

Some effects are described by appearance and carry no duration. A dragged item drops to 0.9 opacity while it moves, and a drop target receives a border highlight and background tint. Loading skeletons shimmer over placeholder shapes, and progress bars change width smoothly.